Seven Opus models can be used when one agent coordinates others in a session: `claude-opus-4-5-20251101`, `claude-opus-4-6`, `claude-opus-4-7`, `claude-opus-4-8`, `claude-opus-5`, `claude-opus-5-5` and `claude-opus-5-6`. Sonnet contributes `claude-sonnet-4-6`, `claude-sonnet-5`, `claude-sonnet-5-5` and `claude-sonnet-5-6`, and Haiku contributes `claude-haiku-4-5-20251001` and `claude-haiku-5-5`. From Fable come `claude-fable-5`, `claude-fable-5-1` and `claude-fable-5-2`, while Mythos supplies `claude-mythos-preview`, `claude-mythos-5`, `claude-mythos-5-1` and `claude-mythos-5-2`. Together these are the supported models for multiagent orchestration in Claude Managed Agents (beta).